**Contentsquare as a Claude plugin**

Contentsquare appears in the Claude marketplace on claude.com as a plugin, with an "Add to Claude" link on its listing. The listing describes the product in one line as an "experience analytics platform for digital businesses."

The listing's central claim is that a business can quickly understand everything its users are doing, and why, directly from Claude. The method it names is conversation: a person asks Claude natural language questions about their analytics.

Data collection is the subject of a second claim. Contentsquare, according to the listing, automatically captures every user action and analyzes it retroactively. The listing adds that no tagging is needed. These statements are how the marketplace entry presents Contentsquare, and they describe the data that a person's questions to Claude concern.

Below the description, the listing names 21 tools. Most of the names fall into families that share a prefix. One family begins with `compute`, another with `search` and a third with `recommend`. The names that begin with `getTop` refer to top errors, top pages and top page groups. The tools `list-projects` and `submitMcpFeedback` belong to none of these families, and `getPageGroupsForMapping` also stands apart from them. The marketplace entry gives only the name of each tool.